Strings such as `mcp-tunnels-2026-06-22`, `agent-memory-2026-07-22` and `context-management-2025-06-27` share a shape: a hyphenated label for the feature, then a full date. All three are Claude API beta names, the values that enable experimental features, and their common convention is written `feature-name-YYYY-MM-DD`. Most beta names look this way, though the convention describes what is typical, and the exact documented spelling always governs. In the Python SDK, a name goes in the `betas` list:

```python
client = Anthropic()

response = client.beta.messages.create(
    model="claude-opus-5-6",
    max_tokens=1024,
    messages=[{"role": "user", "content": "Hello, Claude"}],
    betas=["context-management-2025-06-27"],
)
```

Raw HTTP requests carry it in the `anthropic-beta` header.